**Life of a ralph-loop state file, from creation to deletion**

This sequence follows `.claude/ralph-loop.local.md`, the file behind the ralph-loop plugin for Claude Code, as the plugin-dev toolkit's plugin-settings reference describes it.

**Before setup.** No file exists. A hook built on the quick exit pattern tests `if [[ ! -f "$STATE_FILE" ]]; then exit 0; fi` and returns immediately, which avoids errors in an unconfigured project and runs fast.

**Creation.** The script `scripts/setup-ralph-loop.sh` runs. Its first argument, `$1`, is the prompt. The second, read as `${2:-0}`, is the maximum number of iterations and falls back to 0. The third, `${3:-}`, is the completion promise and falls back to empty. Using `cat > ".claude/ralph-loop.local.md" <<EOF`, the script writes frontmatter containing `iteration: 1`, `max_iterations`, `completion_promise` in quotes and `started_at: "$(date -Iseconds)"`, then places the prompt below it as the markdown body.

**Each pass.** ralph-loop's Stop hook controls the loop, and the value it updates is the iteration counter. The update goes through a temporary file and a move:

```bash
TEMP_FILE="${RALPH_STATE_FILE}.tmp.$$"
sed "s/^iteration: .*/iteration: $NEXT_ITERATION/" "$RALPH_STATE_FILE" > "$TEMP_FILE"
mv "$TEMP_FILE" "$RALPH_STATE_FILE"
```

The reference warns against `sed -i` for such changes, since an interruption could leave the file corrupted.

**Loop exit.** The file is deleted when the loop ends. The multi-agent-swarm plugin differs on these points: its Stop hook sends notifications, it updates a PR number and status, and its file is removed manually or on completion.